**Should a local MCP server have internet access?**

Only if it needs it. A local Model Context Protocol (MCP) server normally has unrestricted egress, meaning outbound network access, and that is the exit through which data can leave. Servers without a network need, such as those operating purely on local files or tools, should run with egress disabled. With containers this takes one flag:

```
--network=none
```

For servers that do need the network, keep a known list of destinations. A server wrapping one API has a short, predictable set, and traffic anywhere else is worth investigating. An outbound-filtering firewall or an egress proxy with a domain allowlist restricts the server to those destinations and logs attempts outside them.